With your own certificates, a Claude Enterprise MCP tunnel gets its certificate authority (CA) added through claude.ai. The person who adds it holds the Owner or Primary Owner role. Because that step happens in claude.ai, the deployed tunnel stack can run without a setup token and without access to `api.anthropic.com`. It does still need a connect token.